Developers who want routine git work (committing, pushing, and creating pull requests) handled by a few simple commands can find a plugin for it in the Claude marketplace on claude.com. It takes over common git operations and writes commit messages with AI, following whatever style conventions the repository has established. The listing names this plugin Commit Commands.